Claude 3.6 Sonnet, in late 2024, marked the first real jump among Claude models for Devin, Cognition's autonomous AI software engineer, according to Silas Alberti, Cognition's SVP of Research. It was the first model that could reliably chain tools together and hold a multi-step task. When Alberti's team plugged Claude 3.6 Sonnet into Devin, internal usage at Cognition tripled.